The Claude Code error that begins `Could not resolve authentication method` means the session reached the API client with no credential at all. Its full text is:

```text
Could not resolve authentication method. Expected one of apiKey, authToken, credentials, config, or profile to be set. Or for one of the "X-Api-Key" or "Authorization" headers to be explicitly omitted
```

One case is handled differently. If an interactive, `-p`, or Agent SDK run displayed `Not logged in` and this string appears in that run's debug log, treat the problem as `Not logged in` and apply the fixes for that error, such as running `/login`.